**`user.message` resumes an idle session**

The `user.message` event starts or continues an agent's work in Claude Managed Agents (beta), and it also resumes a session that has gone idle. Sessions persist between interactions, so you send the event as usual. In production, pass the stored ID of the session you want to resume. The Python SDK call looks like this:

```python
client.beta.sessions.events.send(
    session.id,
    events=[
        {
            "type": "user.message",
            "content": [
                {
                    "type": "text",
                    "text": "Now run the tests against the changes you made earlier.",
                },
            ],
        },
    ],
)
```